**Copying the sign-in settings to a stricter install**

An aquarium runs self-hosted Claude Managed Agents for general staff questions. Now it adds a second deployment whose workers can reach the tank pumps, meant only for the life-support technicians. The developer copies the single sign-on settings from the first deployment unchanged.

Three things need editing before the pump deployment goes live:

* **`audiences`:** Give each deployment entries that no other deployment lists. Each one then refuses the other's tokens, which copied entries would not achieve.
* **Roles:** In each trust level's deployment, give a role only to the callers allowed at that level. For the pumps, that means the technicians' group.
* **`default_role`:** Set none in a trust level's deployment.

The roles matter because every caller with a role can run sessions in every environment of a deployment, with whatever network and files its workers reach.